**Which token claims does a self-hosted Claude Managed Agents server read to work out who's calling? Our provider uses nonstandard names.**

Two fields of the `auth.issuers` entry control this. `subject_claim` names the claim that identifies the caller and defaults to `sub`. `groups_claim` names the claim that lists the caller's groups and defaults to `groups`. Either one accepts a plain claim name, or a name beginning with `/`, which the server treats as a JSON Pointer into nested claims.

```yaml
subject_claim: /profile/employee_id
groups_claim: memberships
```

This example reads the identity from `employee_id` inside the `profile` object and the groups from a top-level `memberships` claim. When `subject_claim` names something other than `sub` or `oid`, agent tokens omit `actor_sub` and `actor_iss` unless `stable_subject` is `true`.